**Organization settings** > **Claude Science** let an admin set two things once for every member of the Claude Science desktop app: the network allowlist for the app's local code-execution sandbox, and the package mirror. Setting them there was an alternative to deploying them through each member's config.toml with device management. The desktop app has closed, and Claude Science is now in Claude.